**`Anthropic::BetaRefusalFallbackMiddleware`: what it leaves in a turn**

`Anthropic::BetaRefusalFallbackMiddleware`, the Ruby version of Claude's client-side refusal fallback middleware (beta), removes the `fallback` blocks that mark model handovers and nothing else from that turn. The Python and TypeScript versions match it. After a fallback partway through a stream, you leave out the earlier blocks yourself: thinking, `connector_text`, `tool_use`, and `server_tool_use` with no result. PHP's `RefusalFallbackMiddleware` does slightly more. It drops unanswered `tool_use` blocks, on streaming requests only, and the other blocks remain your job.